**Tool spans that land in an earlier turn's trace**

After a Claude Code session is resumed, a tool may re-run and its spans may show up under the `claude_code.interaction` root span of an earlier turn. In Claude Code's beta tracing this is intended. Claude Code had stored that turn's trace context, and it attaches the re-run tool's spans there as children. The stored context comes from the turn in which a `PreToolUse` hook deferred the tool call.